**Will I have to relearn the request format for Claude beta features in C#?** *I only know the regular one.*

Very little changes. A beta request in the Anthropic C# SDK is still a `new MessageCreateParams` with `Model`, `MaxTokens` and `Messages`. Inside that object there are two differences: a `Betas` list carries the feature's beta flag, and the user turn is a `BetaUserMessageParam` where the non-beta request uses `UserMessageParam`.

```csharp
using System;
using Anthropic;
using Anthropic.Models.Beta.Messages;

AnthropicClient client = new();

var response = await client.Beta.Messages.Create(new MessageCreateParams
{
    Model = "claude-opus-5-6",
    MaxTokens = 4096,
    Betas = ["<beta-flag>"],
    Messages = [ new BetaUserMessageParam { Content = "Summarize our release plan" } ],
});

Console.WriteLine(response);
```

Replace `<beta-flag>` with the real flag for your feature. Also notice the beta namespace and the `client.Beta.Messages` path, which this form requires.